"Building AI agents for the enterprise," published by Anthropic on April 30, 2026, described the growth in workplace AI use among U.S. employees, from 20 percent in 2023 to 40 percent in the September 2025 Anthropic Economic Index, as significant. The article then said a question remained open: "will AI produce lasting advantages or incremental gains that plateau within a quarter?"